**Q: I've heard some states have overtime rules that go beyond federal law. Does Anthropic's wage-hour-qa skill account for that?**

It does. The wage-hour-qa skill, in the employment-legal plugin of anthropics/claude-for-legal, says that some states have daily overtime and double-time rules that federal law does not. For a question such as "Do we have to pay overtime for X?", it therefore tells Claude to research federal FLSA overtime plus any state-specific overtime rules, naming daily OT, double-time and alternative workweeks. The skill treats the answer as jurisdiction-specific and time-sensitive, and it lists daily or weekly overtime rules among the items Claude should verify are current.